# Worked example: tracing Claude's marks through a newsletter

Marta writes an article in Spanish for her cycling club. In the Claude app, using Claude Opus 5.5, she asks for an English translation and for a PNG chart of the club's ride distances.

**The translation.** Claude Opus 5.5 weaves a watermark into the English text as it generates it. Marta notices nothing, because the watermark is imperceptible and does not alter meaning, quality, or readability. She pastes the text into her newsletter editor, and the watermark goes with it, being part of the text. She then fixes two sentences; the watermark may persist through some editing.

**The chart.** PNG, like JPEG, is a supported file type, so Claude attaches a Content Credential: signed provenance metadata following the Coalition for Content Provenance and Authenticity (C2PA) open standard. The credential is added when Claude creates a file, so it applies only where Claude's file generation features are offered. The Claude apps qualify, as does the Claude Platform (API), including Claude Platform on AWS and Claude in Microsoft Foundry.

**The check.** A club member runs the PNG through the free Claude Content Checker, which finds a Claude-issued Content Credential. The signed label signals that Claude processed the file.

**The interpretation.** Neither mark settles authorship. The distances were the club's own data and the article was Marta's own writing, yet both outputs can carry a Claude mark. The same holds when people use Claude to proofread, summarize, or convert files. A detected mark indicates only that Claude may have generated or processed the content, which could also have been modified, excerpted, or combined with other material afterward, as Marta's text was.